**Closing the terminal and coming back**

Beatriz, a graduate student analyzing survey data, closes her terminal by accident in the middle of a Claude Code conversation and resumes the session two minutes later. She wants to know whether her long history will be processed again from scratch.

Resuming doesn't in itself discard the prompt cache. The API caches by matching the start of each request, called the prefix, against content it recently processed. When Beatriz resumes a session, the next request reads from the cache whatever part of its prefix meets two conditions: it is unchanged, and it is still within the cache lifetime. That lifetime is a time to live of five minutes or one hour, reset by each request that hits the cache. After two minutes her unchanged prefix is still readable. If she resumed the next morning, the request would recompute the full input.